**I'm new to connectors and do a lot of claim verification. Does the CNA TAIWAN NEWS one have anything for fact-checking?**

It does. Among its tools, the 中央社新聞 CNA TAIWAN NEWS connector in the Claude marketplace includes three whose names start with `fact-check-`: `fact-check-guide`, `fact-check-publish` and `fact-check-review`. The listing names them but does not explain what each one does. It does say that fact-checking reports are among the publicly available third-party information the connector draws on. The connector gives Claude direct access to the proprietary database of Taiwan's CNA (中央社), and you need an active account to use it.